For a property-maintenance dispatch product, a developer is sketching a small internal admin page. The wish list has buttons to see existing connections to the company's MCP servers, add one, retire one, and replace a connection's secret. She needs to know which buttons can be backed by real API calls.

All of them can. Claude Platform's Tunnels REST API, found at `/v1/tunnels`, supports creating, listing and archiving MCP tunnels, registering CA certificates, and revealing or rotating the tunnel token. Retiring a connection maps to archiving, and replacing the secret maps to rotating the token.

Before building, she has to request access at https://claude.com/form/mcp-tunnels, because MCP tunnels on Claude Platform are in research preview. Her backend then calls the API with a Workload Identity Federation access token scoped `workspace:manage_tunnels`, plus the headers `anthropic-version: 2026-10-21` and `anthropic-beta: mcp-tunnels-2026-06-22`. Admin API keys are not accepted.